Comparing all cost codes side by side calls for a Claude Platform report with a separate row for every value of a project tag. That is a grouping, so the bracket-first spelling `tags[` used by filters is the wrong one. In the Usage and Cost Analytics API, where project tag reports are in beta (`analytics-usage-cost-2026-08-24`), the dotted spelling does the grouping, with the organization's key substituted for `cost_code`:

```
group_by[]=tags.claude_project[cost_code]
```